**An empty POST that takes work off the queue**

No request body is needed to confirm receipt of a work item in a Claude API self-hosted environment. The environment ID and work ID go in the URL, and the headers declare a zero content length, the API version, the beta name and the bearer key.

```bash
curl https://api.anthropic.com/v1/environments/$ENVIRONMENT_ID/work/$WORK_ID/ack -X POST \
    -H "Authorization: Bearer $ANTHROPIC_API_KEY" \
    -H 'anthropic-beta: managed-agents-2026-04-01' \
    -H 'anthropic-version: 2026-10-21' \
    -H 'Content-Length: 0'
```

This is the beta Acknowledge Work call, which the environment worker supplied in the SDKs and CLI normally makes for the developer.